**Stopping a streamed response early in TypeScript**

Code that has received enough of a streamed reply can cancel the rest. In the Anthropic TypeScript SDK, a `for await` loop that is reading the stream cancels it with a plain `break`. Code can instead call a method on the `MessageStream` returned by `anthropic.messages.stream()`, which also tears down network requests that are still in flight. That method is `stream.abort()`, and `stream.controller.abort()` does the same thing.

```ts
import Anthropic from '@anthropic-ai/sdk';

const anthropic = new Anthropic();

const stream = anthropic.messages.stream({
  model: 'claude-sonnet-5-6',
  max_tokens: 1024,
  messages: [{ role: 'user', content: 'List many river names.' }],
});

let count = 0;
for await (const event of stream) {
  if (++count >= 10) break; // cancels the stream
}
```